**After `/compact` in Claude Code, what's still cached? I haven't touched CLAUDE.md, so I assume that part is safe.**

That assumption doesn't hold. Compaction, whether from `/compact` or automatic, swaps your message history for a summary, and it affects the prompt cache's three layers differently:

- **Conversation:** invalidated, since the shorter history shares no prefix with the old one.
- **Project context** (CLAUDE.md, auto memory, unscoped rules): reloaded from disk and rebuilt even when the files are unchanged, because it's cached together with the conversation.
- **System prompt:** read from the cache if the conversation's prompt is current. When it's out of date, such as after you resume the conversation, Claude Code switches to the current prompt and rebuilds this layer once.